Every Friday, a support team lead named Kofi compares the ticket-volume chart in his team's status page against the current figures, then types the newer totals into a paragraph beneath it. He wants the chart itself to show this week's numbers.

Kofi's status page is a Claude Docs document, a rich-text page that he and Claude write together, available on paid plans (on Team and Enterprise, an admin must have docs turned on). The fix is one request: ask Claude to pull fresh data from the connected tools and update the chart. He might write, "Pull the latest ticket counts from our connected tools and update the volume chart." Because charts and diagrams embedded in a doc are snapshots that never refresh themselves, he needs to repeat the request whenever he wants current numbers, which for him means each Friday.